**Did Ramp really point Fable at its Python monolith's import cycles?**

Yes, according to Ramp CTO Rahul Sengottuvelu, speaking on Office Hours with Boris Cherny. He said he gave the Fable model some of the deep, critical problems in Ramp's large monolithic Python codebase. One instruction was to fix all of the import cycles. The other was to make the app lazy, because booting it involves an enormous number of Python modules. Sengottuvelu reported that Fable made a lot of progress on both tasks and that a lot of the resulting code was merged. His wording was about progress; he did not say that either job was finished.